In context editing, the Claude API clears tool results and thinking blocks from an agent's transcript according to thresholds that can be configured. Nothing is summarized in the process; the material is removed, which keeps the transcript lean. The pattern is meant for agents that run for many turns and build up stale content, such as old tool results and thinking that has already been completed.